Returning from two weeks of leave, a magazine editor needs to catch up. She wants to see what has arrived for her in Wrike, locate the spring issue's work and see what sits beneath it, and she would like to do this from Claude.

The Wrike plugin for Claude includes five tools for finding and reading Wrike work. `get_my_inbox` is the one for her inbox. `search_items` searches items and `search_spaces` searches spaces. Once an item is found, `get_item_details` gets its details and `get_items_children` gets the children of items, meaning the items beneath them.

The plugin's marketplace listing says it gives access to a Wrike workspace directly from Claude to plan, prioritise, update and track work, and these search and get tools serve the tracking side. All five are named at claude.com/marketplace/plugins/wrike.